**Getting download links for a Zoom user's recordings in a date range**

Download links, file types and sizes for a Zoom user's recordings come from the `recordingFiles` selection on each recording node, which sits beside `totalSize`:

```graphql
totalSize
recordingFiles {
  id
  fileType
  fileSize
  downloadUrl
}
```

The date range is set by two `DateTime!` variables, `$from` and `$to`, passed to `recordings(from: $from, to: $to, first: 50)` inside `user(id: $userId)`. This is the `GetRecordings` example for the beta Zoom GraphQL API, found in the GraphQL reference of the partner-built Zoom plugin in Anthropic's knowledge-work-plugins repository.